Marco, a technical writer, asked Claude to write a Claude Code mod during his session and then to tweak it. The tweak had no effect, and when he said so, Claude seemed unaware of any error. The transcript holds the explanation: a line starting with the mod's name and ending with a reason, in one of two forms.

```
This mod's change didn't load, so the earlier version is still running: <reason>.
This mod didn't load, and the earlier version is no longer running: <reason>.
```

The first tells Marco the old version is still active; the second tells him it is gone. Claude never sees this line. To get a fix, Marco copies the whole line and pastes it into his next message.